During testing of a language exchange app for Android, Olumide notices that the screen goes stale. A partner who hung up still has a tile, and the mute icon stays the same when someone turns off their microphone. The app uses Zoom's Video SDK with a custom interface that his team drew themselves.

The Zoom plugin's Android Video SDK skill, part of a partner-built Claude plugin in Anthropic's knowledge-work-plugins repository, makes this a step of its implementation path: the app binds SDK events to UI state. The events it names are user join and leave, and changes to video, audio and share. With a fully custom UI, that binding is the app's job. Olumide should remove the tile on a user leave event, add one on a join, update the mute icon on an audio change, and treat video and share changes the same way.